Idle check-ins are the turns Claude Code starts on its own in an interactive session to review background work that is delaying a `/goal`. Their number is limited: Claude Code starts no more than three per goal between one user prompt and the next. The third states that idle check-ins are paused until the user sends another prompt. Before Claude Code v2.1.246 there was no such cap, and the idle check-in feature itself requires v2.1.236 or later.